Split metadata, the method of editing OAuth metadata documents for an MCP tunnel in Claude Enterprise, changes `issuer` to the tunnel hostname of the authorization server's route. Check each other application that validates that value. If the authorization server writes `issuer` into its tokens, make the MCP server accept the old value and the new one. Any `iss` value (RFC 9207) in the redirect after sign-in must be an exact match for the new `issuer`, or Claude refuses the sign-in.